**Did service accounts and identity federation leave beta too, or only the basics?**

*I assumed just members and workspaces got promoted in the Claude SDKs. We mostly automate service accounts.*

The change was wider than that. In the SDK and `ant` CLI releases of September 30, 2026 (Python SDK 1.10.0, TypeScript SDK 0.130.0, and `ant` 1.37.0 among them), Admin API methods for ten areas came out of beta:

1. Organization info
2. Members
3. Invites
4. Workspaces
5. API keys
6. Rate limits
7. Service accounts
8. Workload identity federation
9. Customer-managed encryption keys
10. Compliance settings

They were called under `client.organization` in the SDKs and `ant organization` in the CLI, while `client.beta.organization` and `ant beta:organization` were kept.